**Removing a second HTTP call from a game-level builder**

An indie developer's puzzle-level generator uses a homemade relay. When the cheap model prints "HELP", her server stops, posts the conversation to a stronger model, pastes the reply back and restarts generation. The relay code keeps breaking.

The Claude advisor tool, in beta under the header `advisor-tool-2026-03-01`, does this work on Anthropic's side. She adds the `advisor_20260301` tool to her Messages API request. When the executor (the faster model) calls it, Anthropic runs the advisor (the stronger model) server-side as a separate inference pass, returns the guidance to the executor, and generation continues. Everything takes place within one `/v1/messages` request, so her application makes no additional round trips.

She still has to handle one case: a turn can pause in the middle of the call, and her code then resumes it by sending a follow-up request.